**Q: Pilot's been live a month. Roll out or not?**

Compare its results to your baseline first. Anthropic's article "The path to an AI-native SDLC" says to add more teams only if you hit your speed target while reverts stay flat. Its grid for judging a pilot after 30 days live, which uses shipping in 15 days as the speed mark, gives four outcomes:

- Speed met, revert rate not up: roll out to more teams.
- Speed met, revert rate up: add tests for the missed bugs.
- Takes longer, revert rate not up: recheck the bottleneck.
- Takes longer, revert rate up: go back to shadow mode, where Claude reviews without acting.